**I'm new to Zoom development and about to run `/build-zoom-meeting-app` from the Zoom plugin for Claude. I assume it goes straight to the docs for my platform, right?**

Platform references come third in that skill's workflow. The `/build-zoom-meeting-app` skill, in the partner-built Zoom plugin in anthropics/knowledge-work-plugins, tells Claude to begin by confirming whether you want a Zoom meeting or a custom video session. If you need actual Zoom meetings, its second step is to route you to Zoom's Meeting SDK. After those two steps, Claude is told to pull in the relevant platform references. It helps to know beforehand which of the two kinds of session you are building.